A dozen teachers at a middle school in Ohio have each asked Devon, the school's IT specialist, how to get Claude. He has been answering one by one and wonders whether the whole staff could be covered in a single setup instead.

They can, through Claude for Teachers, which is free for verified US K-12 educators through July 30, 2028. For a school-wide or district-wide deployment, an authorized administrator sets up a free Claude Enterprise organization for the teachers. District technology leaders and school IT staff are the people this route is meant for. Devon can apply if he is authorized to set up technology for the school and can accept the K-12 terms on behalf of its staff. He would start at claude.ai/k12districts using his school email address, after checking that nobody else on the same email domain has an application open.